# Balancing content quality against technical correctness

How much should valid syntax count next to a good answer when Claude generates code? That depends on the use case, and the weights on the model grader score (content quality) and the code grader score (technical correctness) can be adjusted to favor whichever matters more. When the two should count the same, the Python evaluation uses the plain average of the scores:

```python
score = (model_score + syntax_score) / 2
```

Here `model_score` comes from the model grader and `syntax_score` from the code grader.